Details about a blocked upload have to come from your own system, since Anthropic's log for Inference hooks file checks (beta, Claude Enterprise) notes only that a file was concerned. The same limit applies to a file that went through because the AI security server's verdict could not be obtained. For denials, you can link the two sides using the identifiers carried by each denial record in the organization's Activity Feed.